`"invalid"` is one of the values of the top-level `status` returned by the Claude API's beta `mcp_oauth_validate` endpoint, which probes a vault's MCP OAuth credential against its MCP server. It covers two situations: the probe reached the MCP server and the server rejected the credential, or no access token is stored at all. If a refresh was tried, it didn't recover the credential. Usually the end user needs to authorize again.